A build engineer wants the team's fraud-review notebook to run in the nightly pipeline. The trouble is that the agent stops to wait for a person on risky cases, and nobody is at a keyboard at 3 a.m. A teammate has also asked to try another model without editing code.

The Claude Cookbook's MongoDB Atlas recipe for Claude Managed Agents handles both with environment variables. Setting `AUTO_APPROVE=1` resolves the human-in-the-loop gate deterministically, which is meant for CI. That gate is the native `requires_action` pause in Managed Agents, where the agent normally waits for a human.

```bash
AUTO_APPROVE=1
```

For the teammate's request, `COOKBOOK_MODEL` overrides the agent model. When it is not set, the recipe uses its default, `claude-haiku-5-5`. The pipeline still needs `MONGO_URI` and Anthropic API access, as any run of the notebook does.